Upgrading a Claude apps gateway to v2.1.321 or later can hand developers additional MCP servers, and the credentials in those servers' `headers`, if the gateway applies every matching policy through `policy_mode: layered`. From that version, servers defined in different matching policies accumulate by name. An admin who wants one policy to pull in nothing from lower policies gives that policy's `cli` or `code` block an empty map for the key involved, written as `managedMcpServers: {}`.